**Am I right that Claude's Product Legal plugin only checks whether marketing claims have evidence behind them?**

Substantiation is only one of three things it looks for. The marketing-claims-review skill in the Product Legal plugin reviews marketing copy for claims that need substantiation, claims that need reframing and claims that need cutting. A claim can therefore be flagged because it should be worded differently or removed, and not only because it needs support. To use the skill, say something like "review this marketing copy", "check these claims" or "can we say this".